**We have a Claude Console organization for our API work. I assumed we could use the Plugins API from there to manage plugin installation settings. Can we?**

No. The Plugins API is available to Claude Enterprise organizations only, and Claude Platform (Claude Console) organizations are explicitly excluded. That restriction covers Set Plugin Installation Setting (`POST /v1/organizations/plugins/{plugin_id}/installation_settings/{target}`), the endpoint that sets an organization-owned Plugin's installation setting for the organization or for one RBAC Group. A second exclusion also applies: the Plugins API is unavailable to any organization with HIPAA readiness enabled. To call it, you need a Claude Enterprise organization that does not have HIPAA readiness enabled.